**Worked example: adding Google Workspace to @Claude and finding it absent from an old thread**

Suppose an admin wants to link Google Workspace to @Claude, the agent that responds when tagged in Slack and is backed by remote Claude Code sessions. The behavior traced here is the behavior described by the `config-guide` skill of the claude-tag-troubleshoot plugin, from the anthropics/claude-tag-plugins GitHub repository.

The admin begins at claude.ai → admin settings → **Claude in Slack** and selects the identity profile that should carry the integration. Next the admin opens **Connections** and adds the Google Workspace connection. (A preset, which is a one-click integration template, would be added from **Presets** at this same step.)

Google Workspace is the guide's example of an OAuth-based connection, so the last installation step applies: the admin is taken through the provider's consent flow and completes it. The flow yields a token, and that token is saved as a credential on the identity profile selected earlier.

The admin then returns to a Slack thread that was opened the day before, tags `@Claude`, and finds that the new connection cannot be used there. This outcome matches the documented behavior. Existing Slack threads keep the configuration they were started with, and yesterday's thread began before the connection was installed. A new connection takes effect on the next new session.

The fix is to start a fresh thread. Tagging `@Claude` in that thread is how the admin gets to use the Google Workspace connection that was just added.